**Q: My connection died halfway through a streamed follow-up turn on a Claude message thread. I never saw the end of the stream. Is the whole conversation lost, or can I retry?**

Retry first. On a message thread (the Messages API beta `message-threads-2026-08-12`, which stores a conversation server-side for a short time), a continue request sends only the new messages and points at the previous response `id`. If its stream drops before `message_stop`, send that same continue request again.

The retry may come back as a 400 with `thread_already_continued` or `thread_continue_in_flight`. In either case, replay: send the full conversation from your own copy, including `system` and `tools`, in a new request with `"thread": {"type": "create"}`. That starts a fresh thread, so keep a local history for this purpose.